**Risk detection sounds useful, but we don't have self-hosted Claude Managed Agents yet. Who do we talk to?**

Contact your Anthropic account team, which is how you request access to self-hosted Claude Managed Agents. If you belong to a Claude Console organization that already has access, sign in to the Claude Console at platform.claude.com and switch to that organization. Risk detection itself gets turned on in the console on your own server, where you choose the agents that it reviews. For that you need a release that includes risk detection, the `admin` role, and a server inference credential that can call Claude Haiku 5.5 (`claude-haiku-5-5`).